Memory stores in Claude Managed Agents (beta) appear at `/mnt/memory/` in both environment types, but they arrive by different means. In a cloud environment, Anthropic mounts them at that path. In a self-hosted sandbox, they are downloaded to `/mnt/memory/` and synced by the worker, the program you run to carry out tool calls. On Claude Platform on AWS and Claude Models on Google Cloud (Anthropic managed), only cloud environment sessions can use memory stores.